**Q: A plugin's MCP server is ignoring what I set in `orgPluginSettings`. It has the same URL as a server we push centrally. Is that related?**

Very likely. In Claude Desktop on 3P (third-party), the policy of a `managedMcpServers` entry also covers any plugin server that has the entry's URL or name. That plugin server then follows the managed entry instead of `orgPluginSettings`, and this holds even when the entry has no `toolPolicy` (per-tool approval settings) at all. Two kinds of entry have conditions. A built-in entry, meaning one that sets `server` to turn on a bundled connector, applies this way only if it has a `toolPolicy`. A local entry applies only where it has a `command`. To set approval for that plugin server, put the rules in the matching entry's `toolPolicy`.